Farah Afolabi runs a small data team and wants her coding assistant to work only with what is in the repository during a refactor, without pulling pages from the web. Claude Code 2.1.285 added an environment variable for this: `CLAUDE_CODE_DISABLE_WEB_FETCH`, which turns off the WebFetch tool, the tool Claude Code uses to fetch web pages.

Her company is on a Team plan, so a second change in 2.1.285 affects her too. If the organization policy couldn't be loaded at startup, Team and Enterprise sessions withhold WebFetch until that policy loads. The same holds for sessions whose sign-in plan Claude Code can't determine. A colleague who finds WebFetch missing at launch may simply be waiting on the policy.